# Worked example: four interruptions in one Claude Code session on a Mac

A developer opens Claude Code in a terminal on a Mac and asks Claude to review a project, check a vendor's documentation page and run the tests.

**First stop.** Claude Code prints:

```text
git is not installed on this Mac. To install it, run xcode-select --install, then try again.
```

The message carries its own fix. She runs the command it names and then retries her request:

```bash
xcode-select --install
```

**Second stop.** The fetch of the vendor's page ends with `No data for <n>s. The site or this network isn't answering.` She knows this site is slow to respond, which is the situation the environment variable `CLAUDE_CODE_WEBFETCH_SILENCE_MS` addresses. She sets it to a longer time, remembering that the value counts milliseconds while the message counts seconds.

**Third stop.** The test command fails with `The sandbox could not create <dir>, a folder it must protect from the command, because the temp disk is full`. The remedy is to free space on the temp disk or to repair it. She deletes old files she had left there and has Claude run the test command again.

**Fourth stop.** Two later calls each report `This call was interrupted before it returned a result`. One was the test run, and the other was a file listing she no longer cares about. A rerun is worthwhile only if the result is still needed, so she asks Claude to run the tests again and lets the listing go.